`ports` left empty in a Claude Tag rule event means that the domain entry matches all ports, and `methods` left empty means that it matches all methods. Both fields belong to the Activity Feed events `ccr_agent_proxy_rule_created` and `ccr_agent_proxy_rule_updated`. One exception applies. If the organization uses a customer-managed encryption key, or couldn't be checked for one, fields such as `hosts` and `methods` are empty whatever the change was, while the events keep their IDs. The Claude Tag API is in beta for Claude Enterprise organizations only.